Crisis helplines, including those that Claude shows in its crisis support resources, can be contacted more than once. Reaching out multiple times is okay. The caveat is that some services have guidelines about how often a person gets in touch. You can ask the responder about that helpline's approach to frequency once you are connected.